Extra middleware can be placed behind a Python client's existing middleware by making a copy of the client that carries both sets. The Anthropic Python SDK orders them with the original entries at the front and the additions at the end. Several additions are supplied as separate arguments, one per middleware function. The method that builds this copy is `with_middleware()`.

```python
message = client.with_middleware(first, second).messages.create(
    model="claude-opus-5-6",
    max_tokens=1024,
    messages=[{"role": "user", "content": "Hello, Claude"}],
)
```